# Decision guide: which event answers a tool call in Claude Managed Agents?

An agent in Claude Managed Agents (beta) can call three kinds of tools. The kind of tool, the permission policy and the environment determine what your application sends.

**Is the call waiting on a permission policy?** When a policy requires confirmation, send `user.tool_confirmation` to approve or deny the call. This one event type covers agent tools, MCP tools and custom tools.

**Is it one of your custom tools?** The call arrives as `agent.custom_tool_use`. If it is allowed, reply with `user.custom_tool_result`.

**Is it a prebuilt agent tool, such as bash or a file operation?** The call appears as `agent.tool_use`, and the outcome of running it is reported in `agent.tool_result`. Check the environment next. In a session with a `self_hosted` environment, your integration must supply the `agent_toolset` results through `user.tool_result`. The SDK helpers and the CLI handle that automatically. Sessions in other environments do not use `user.tool_result`.

**Is it a tool on an MCP server?** The pair to watch is `agent.mcp_tool_use` for the call and `agent.mcp_tool_result` for its result.

To see how a prebuilt or MCP call was judged, read the call event. Both `agent.tool_use` and `agent.mcp_tool_use` carry `evaluated_permission`, and they usually carry `evaluation` as well. The Java and PHP SDKs spell the first field `evaluatedPermission`, and the C# and Go SDKs spell it `EvaluatedPermission`. Because `evaluation` is only usually present, a handler should accept an event that lacks it.